**`POST /users/{userId}/meetings` in Step 3 of the Zoom plugin's chain**

`POST https://api.zoom.us/v2/users/{userId}/meetings` is the call that the Zoom plugin's "User and Meeting Creation Chain", in Anthropic's knowledge-work-plugins repository, uses in Step 3 to create a meeting for a specific user. The `userId` in the path may be a user ID or an email address. The request carries a Bearer token and a JSON body with `topic`, `type`, `start_time`, `duration`, `timezone`, `agenda` and `settings`. Its headers in the example are:

```javascript
headers: {
  'Authorization': `Bearer ${accessToken}`,
  'Content-Type': 'application/json'
}
```